After years of building consumer apps, a product manager joins a team that makes tools for drug researchers. She cannot see why adding AI here is expected to be harder than it was in her last job.

Anthropic's case study on Benchling, the R&D platform for biotech, calls building effective AI in life sciences uniquely challenging and gives three reasons. Biological data is fragmented, highly specialized and complex. Scientific workflows are nuanced and often opaque to machines. Intellectual property concerns are significant. The case study sets these obstacles against large potential: AI models that can analyze scientific data, draft regulatory filings or generate novel hypotheses that suggest new research directions. Benchling's response was to embed AI agents, using Claude in Amazon Bedrock, directly into the workflows that scientists already run on its platform.